A runbook draft for a car-rental company's fleet-lookup assistant reads: issue the new server certificate, roll it out, then tell an admin about the new signer. The team supplies that server certificate itself.

The draft needs reordering. On a Claude Enterprise MCP tunnel with a supplied server certificate, you add the new certificate authority (CA) to the tunnel first, together with an Owner (Owner or Primary Owner). Only after that do you deploy a certificate from the new CA.

The corrected sequence is to record the old CA's fingerprint, create the new CA, add it with an Owner, and then renew the server certificate on every install. Book the Owner's time accordingly. Check for space as well, because a tunnel has a limit of two CAs. The Owner can see the current ones under **Certificates** on the tunnel's page, reached from **Organization settings > Tunnels** in claude.ai.